**Writing a logger for Claude Messages API tool calls. Which fields will each call have, and where do I find them?**

Look in the `content` array of the message whose `role` is `assistant`. Each call is a content block with `type` set to `tool_use`, and it carries three more fields: an `id`, the `name` of the tool, and an `input` object that holds the arguments. A weather lookup looks like this:

```json
{
  "type": "tool_use",
  "id": "toolu_01A09q90qw90lq917835lq9",
  "name": "get_weather",
  "input": { "location": "San Francisco, CA" }
}
```

Have the logger select blocks by `type` rather than by position. A `text` block often comes ahead of the call in the same array, so the `tool_use` block is not always the first entry.